Claude Code has just suggested deploying from `main`, and Kwame, who handles releases for a ticketing site, knows that his team deploys from `release`. He doesn't want to make the same correction next week. Claude Code's auto memory is the feature for this: facts saved there carry into later sessions. He states the correction with the words "remember that" in front:

```
remember that we deploy from the release branch, not main
```

Claude saves the fact to auto memory and starts every future session knowing it. The same prefix works whenever Claude misses something it should have known about the project, so the next time Kwame corrects a project detail, he begins with "remember that…" instead of a plain correction.